**Q: Is checking `max(width, height) <= 1568` enough to guarantee that Claude leaves an image alone?**

No, that check misses the visual-token limit. The Claude API's standard tier, which covers all models other than Claude 4.7 and later, caps the long edge at 1568 px and also caps the image at 1568 visual tokens. Tokens are counted as `ceil(width / 28) * ceil(height / 28)`.

A 1075x1520 scan shows the gap. It passes your test because both sides are under 1568, yet it costs 39 * 55 = 2145 tokens, so Claude downscales it to 924x1307, or 33 * 47 = 1551 tokens. Add the token test to your guard. Claude 4.7 and later models have higher limits, 2576 px and 4784 tokens, and that scan fits within them.